**`context.emailAPI`**

`context.emailAPI` is the part of `ActionContext` that lets an action in Anthropic's Email Agent Demo read email. `ActionContext` is the object passed to an action's `handler` function. The API has five methods: `getInbox`, with options such as `limit` and `includeRead`; `searchEmails`; `searchWithGmailQuery`, which takes a Gmail query string; `getEmailsByIds`; and `getEmailById`.

```typescript
await context.emailAPI.getInbox({ limit: 30, includeRead: false });
await context.emailAPI.searchEmails({ from: "sender@example.com" });
await context.emailAPI.searchWithGmailQuery("from:sender after:2024/01/01");
await context.emailAPI.getEmailsByIds(["id1", "id2"]);
await context.emailAPI.getEmailById("email-id");
```